**Who controls an agent's stored notes**

What an agent's cross-session notes contain, and how long they are retained, is under the developer's control on the Claude API, because the developer builds the storage backend. In practice the client code has to handle the commands `view`, `create`, `str_replace`, `insert`, `delete` and `rename` when the model calls for them. Those six commands belong to the memory tool, whose identifier is `memory_20250818` and which needs no beta header.